**How to use the Netlify Skills plugin in Claude Code**

These steps apply to Netlify Skills, a plugin on the Claude plugin marketplace that brings comprehensive Netlify platform knowledge into Claude Code through a set of skills, which are references on Netlify features.

1. Install the plugin.
2. Work on a Netlify project. After installation, the skills activate automatically while you are working on Netlify projects.
3. Ask Claude for help with any Netlify feature. Claude draws on whichever skill is relevant to the request.

The plugin's marketplace listing offers seven example prompts, sorted here by the kind of work involved.

To build backend features:
- "Create a serverless function that handles POST requests at /api/submit"
- "Set up Netlify DB with Drizzle ORM and create a users table"
- "Add an edge function for geolocation-based redirects"

To control how content is delivered:
- "Configure image CDN transforms for responsive thumbnails"
- "Set up caching headers and CDN purging for my API routes"

To ship a site or connect it to AI services:
- "Deploy my site with the Netlify CLI and set up environment variables"
- "Route AI requests through the Netlify AI Gateway"

None of these prompts names the plugin or a particular skill. Each one describes a task in ordinary language, usually mentioning the Netlify feature involved, such as Netlify DB (Netlify's managed Postgres) or the Netlify CLI (its command-line tool).